**One list call covers what Claude Enterprise members get from each plugin**

After a rollback to an older plugin version, a list from the Claude Enterprise Plugins API shows that older version's display name, description, declared version, scan result, components, and reach. Those values follow the served version (the one members receive), which may not be the newest one stored. The record carrying them is the plugin object, and one exists for plugins in the organization's marketplaces as well as for plugins in members' personal marketplaces. The matching field names are `display_name`, `description`, `manifest_version`, `content_scan`, `components`, and `reach`.